Over several weeks, Mei, a nurse exploring health technology jobs, has told Claude which roles she ranks highest and what she cares about in an employer. None of that is in her resume. She has been keeping a note on her phone to paste in as a reminder.

Claude's Memory feature covers this. Within a Project, a space in Claude that groups related conversations and files, Memory allows Claude to learn from the conversations themselves. It remembers things like career priorities, target roles and preferences, and builds on previous discussions.

Mei creates a Project for her career work and holds those conversations inside it. Files she uploads to Project Knowledge supply the documents, while Memory carries forward what she has said along the way. A later chat about a new posting can then build on the priorities she described earlier.